**Fixing the WSL2 connection while leaving the network mode alone**

Omar builds PHP services in PhpStorm on Windows and runs Claude Code in WSL2. Claude Code reports "No available IDEs detected", but his other Linux tooling works as it is, and he doesn't want to change how WSL2 does networking.

Allowing WSL2 traffic through Windows Firewall suits him. It is the recommended fix for connecting Claude Code on WSL2 to a JetBrains IDE because it keeps the existing WSL2 networking mode.

The firewall rule needs his WSL2 subnet, so he first runs this inside the WSL shell:

```bash
hostname -I
```

He takes the first two segments of the address and follows them with `.0.0/16`. An address of `172.21.123.45`, for example, gives the subnet `172.21.0.0/16`. That range goes into the firewall rule, which he creates in PowerShell as Administrator before restarting PhpStorm and Claude Code.